**I rotated a secret and changed the variable behind a `_wo` argument, expecting the Anthropic Terraform provider to pick it up. What else has to change?**

The version argument. In the beta `anthropics/anthropic` provider, arguments ending in `_wo` are write-only and are where secrets go. Set the matching `_wo_version` argument alongside the secret, then change that version whenever you want to send a new value.

Supply the secret from a variable declared as ephemeral:

```hcl
variable "rotated_secret" {
  type      = string
  ephemeral = true
}
```

A rotation therefore means providing the new value, changing `_wo_version` and applying. Write-only secrets need Terraform 1.11 or later, and the exact argument names are on each resource's Terraform Registry page.